**Q: When an admin sets a plugin override for a group, does the "previous" value in the Compliance API show the organization's setting that applied before?**

No, it shows the earlier value at the same level as the change. In a `plugin_installation_preference_updated` activity from GET `/v1/compliance/activities`, `previous_installation_preference` is the installation preference before the org admin's change, taken from the organization level for an org-level change and from the group level for a group-level override.

The field is absent when no preference was set at that level before. If an admin creates an override for a group that had none, expect no `previous_installation_preference`, whatever the organization-level value was. Read the absence as "nothing was set at this level."